# Following Three Outbound Requests From One Session

An agent on Claude Managed Agents (beta) is updating a price report in a cloud environment whose networking is `limited`, meaning the environment has a list of allowed hosts. It makes three requests, and different limits apply to each.

**First request: an upload from `bash`.** The `bash` tool runs in the sandbox, which in a cloud environment is an isolated Linux container belonging to this session alone. Environment networking, the tool set, and permission policies limit it, as they do the file tools. On an open network, such a command could post a file to an outside host. Limited networking is one control for that risk, and the `web_fetch` domain list is the other.

**Second request: a `web_fetch` call.** This tool runs on Anthropic's servers, as does `web_search`. Both are subject to the tool's domain list and to the organization's web search and web fetch settings in the Claude Console. Because this cloud environment is `limited`, its allowed hosts apply to them as well. `web_fetch` also needs the URL to have appeared earlier in the session.

**Third request: a script calling the pricing service.** The key is an environment variable credential in a vault, so the secret stays outside the sandbox and the script sees only a placeholder. Three things limit the credential: the hosts it allows, its injection location, and the environment's allowed hosts.

The finished report stays in this session's filesystem, which other sessions in a cloud environment do not share. A memory store behaves differently: every session that attaches the same store shares it.